A programming instructor adapts Anthropic's Python tutorial for async tools into a grading helper, which tests student submissions in the background and has Claude write feedback. On a trial run the feedback never completes, and the terminal shows this line:

```text
Claude stopped early: max_tokens
```

The message comes from the tutorial's loop on the Claude Messages API. The loop continues only when `stop_reason` is `tool_use` or `end_turn`. For any other reason it prints the reason, ends, and leaves that response out of `messages`. Here the response reached the `max_tokens` value in the request, which the tutorial sets to 1024.

The fix is to raise `max_tokens` in the loop's request and run the program again:

```python
response = client.messages.create(
    model="claude-opus-5-6",
    max_tokens=4096,
    tools=tools,
    messages=messages,
)
```

The value 4096 is only an example. An exit with a 400 error is a different symptom, and its message should be looked up among the async tool errors.